Every time someone on Rachel's editorial team asks the assistant a question in Slack, they append the same request: keep it short and cite where it came from. People forget, and the replies vary from thread to thread.

Claude Tag, Claude working in a Slack workspace, accepts standing instructions for a channel. Rachel sets one by telling Claude in that channel, the way she would ask a teammate:

```text
@Claude remember for this channel: keep replies short, and always include a link to the source.
```

The instruction saves to channel memory, where Claude keeps such instructions for that channel. It applies to everyone's threads in the channel, not only Rachel's, so it should be something the whole team wants. She can verify it later by asking "what do you remember about this channel?"